Before lunch, Hannah added a linter install to her Claude Code cloud environment's setup script, the Bash script that runs before Claude Code launches. Afterward she returned to the session she had left open and asked Claude to lint the project, but the linter wasn't there.

In an Anthropic-hosted environment, the setup script doesn't run when a session's VM is restored after being idle. An edited script reaches an existing hosted session only if that session's VM was reclaimed and is then rebuilt. Leaving the session idle and coming back is therefore not a way to pick up the edit.

To get the change right away, Hannah has two options. She can run the new commands in the current session, or she can start a new session. Editing the script is one of the changes that makes it run again to rebuild the environment cache.